**Files in Message Threads**

A message thread, the server-held conversation offered in beta on the Claude Messages API (header `message-threads-2026-08-12`), holds files by reference. Continue requests send only new messages, but the stored conversation still points to files that earlier turns used. Keep every file the conversation uses available, including ones that appeared only in the first create request and haven't been mentioned since.